**Planning a first email program for a small candle shop**

A woman who sells handmade candles online has collected a few hundred customer addresses and has never sent them anything. She wants help deciding what to send, which messages should go out automatically, how to divide her list and how new visitors should join it.

One plugin in the Claude marketplace covers those four planning jobs. Email Marketing Skills - Automations.app, published by Poptin, contains 21 skills for planning email marketing campaigns, email automations, segments and signup flows. Her questions line up with that list. What to send is a campaign, the automatic messages are automations, the divisions of her list are segments, and the way visitors join is a signup flow. She can look for the plugin in the Claude marketplace under its full name, Email Marketing Skills - Automations.app, with Poptin shown as the publisher.